**Q: We run Claude Desktop as a third-party deployment, and some of our staff only have Chat. I told them the skills in our organization's plugins are a Cowork thing. Is that still right?**

That advice is out of date. Claude Desktop v1.44121.4, released on 2026-09-02, added support in Chat for skills that come from organization-provided plugins. The change was listed for third-party (3P) deployments.

The same release also gave Chat-only users a place to work with those plugins: they could now see and manage them under Customize, the same way it works in Cowork. If a Chat-only colleague can't find the organization's plugins under Customize, check whether their app is on v1.44121.4 or later.